**Design note: a hand-built pilot on the Claude for commerce blueprint**

*Context.* A retailer wants a first version of the shopping agent from Claude for commerce, the open-source blueprint for commerce agents on Claude. The team calls Claude through Amazon Bedrock and prefers to adapt the code directly instead of using the blueprint's Claude Code plugin.

*Runtime.* The team picks the Messages API implementation. That runtime and the Claude Agent SDK runtime both work against the Claude API, Amazon Bedrock, Claude Models on Google Cloud (Google managed), Microsoft Foundry, or a gateway the team operates. The Claude Managed Agents implementation was ruled out because it runs on the Claude API.

*Adaptation work.* Adapting by hand has three parts:

1. Implement the shopping backend interface over the retailer's services. This interface is the single route by which the agent reaches catalog, cart, preferences, order, policy, and fulfillment systems. A merchant agent would use its own backend interface.
2. Turn off, through the configuration flags, any system the retailer does not have. The tools and prompt lines for a disabled system drop out.
3. Set the brand name, the assistant name, and the voice.

*Pilot scope.* Full coverage of the interface is not required at this stage. The pilot implements search and product details and stubs everything else.

*Later work.* The repository's backend guide covers identity and credentials, ordered flows, checkout hand-off, and products with options, which the team will consult when replacing the stubs with real services.